**After the MCP tunnel Helm chart renews the server certificate, should I schedule a restart of the Deployment? And what permissions does that job need?**

Skip the restart. The proxy hot-reloads the certificate from the Secret mount, so the Deployment keeps running and picks up the new one.

As for permissions, the cert-renew job needs only the Kubernetes RBAC that the chart grants it. Renewal is local: the job signs a fresh certificate with the CA already stored in the Secret and makes no API calls.

This CronJob exists only with programmatic access, the mode in which the chart authenticates through Workload Identity Federation. Watching the expiry date and confirming that renewal finished are still up to you. MCP tunnels on Claude Platform are in research preview.